To hear from one modeled person at a time in Claude, a user might type "How would a skeptical new signup describe what we do after five minutes?" or "Ask a power user what almost made them cancel last month". A colleague can be the subject too, as in "Ask my support lead's twin what is eating their week". Each is a starter prompt that the august connector's listing suggests for interviewing its digital twins.